A procurement specialist named Victor needs order statuses from a supplier's portal that sits behind a login. He looks through Claude Cowork's connectors, the links that let Claude reach into apps, and finds nothing for it. He resigns himself to copying the pages by hand.

Claude in Chrome is the bridge for this case. It is a browser extension that lets Claude read web pages and interact with them directly. It suits tools that have no connector, such as internal dashboards, vendor portals and web apps behind a login, so a missing connector doesn't put the data out of reach.

Victor should check one thing before planning around it: Claude in Chrome may not be available on some enterprise plans, and he needs to find out whether his company's plan is one of them.